A graduate student in a cardiology lab has been asked to draft the part of a trial plan that says who cannot join, what participants must give up while enrolled, and what happens to people who fail the entry checks. She wants a standard outline to follow. The clinical-trial-protocol skill in Anthropic's anthropics/healthcare GitHub repository includes one, the NIH-FDA clinical trial protocol template at `assets/FDA-Clinical-Protocol-Template.md`. It is a suggested format for Phase 2 and 3 trials run under an Investigational New Drug (IND) or Investigational Device Exemption (IDE) application. Under "5 Study Population" she finds 5.2 Exclusion Criteria, 5.3 Lifestyle Considerations and 5.4 Screen Failures, which match her three questions. The template asks writers to keep all sections in the same order and to mark any that don't apply as not applicable.